The beta period of the Plugins API, used by Claude Enterprise organizations, ended on December 14, 2026. Requests stopped needing the `ce-plugins-2026-09-01` beta header on that date. Dropping the header comes with one requirement and one change. The requirement is that the request includes a valid `anthropic-version` header. The change is in the response, where `content_scan.reason` values use underscores in place of hyphens, so `credential-exposure` is returned as `credential_exposure`.